**Screen share fails or stays blank in the Zoom Video SDK for web**

When `startShareScreen()` throws a failure or displays nothing, the Zoom plugin's Video SDK web troubleshooting guide points to a mix-up between video and canvas elements. The method needs one or the other, and passing the wrong type breaks the share. In TypeScript, the video case is written with a cast:

```javascript
await stream.startShareScreen(video as unknown as HTMLCanvasElement);
```

The canvas case needs no cast:

```javascript
await stream.startShareScreen(canvas);
```

To learn which applies, ask the media stream beforehand with `stream.isStartShareScreenWithVideoElement()`: true selects the video element, and otherwise the canvas is used.